**New plugin is stored but members can't get it**

*After our marketplace synced, a brand-new plugin exists but nobody can use it, and an older plugin stayed on its previous version. Both ship the same odd file. Content scanning is on. Why two different results?*

If that file is one the content scan cannot check, this matches how a Claude Enterprise plugin marketplace synchronization works with scanning on. The outcome depends on whether the plugin already existed.

For an update to an existing plugin, the synchronization skips the update if it finds the problem, and the served version (the one members get) stays as it was. A plugin that is new to the marketplace is stored, but its scan ends `errored`, which withholds it from members. The Plugins API's marketplace validation runs no scan and reports no error for such files.